Fast mode is an option for two Claude models, Opus 5.5 and Fable 5.2. Anthropic's pricing page says that it gives up to 2.5x faster speeds and costs 2x standard pricing. The speed figure is stated as a maximum ("up to"), whereas the price is stated as a flat doubling of the standard rate.